Whether an app is running in a meeting, in the main client, in a webinar or in an immersive context is reported by the Zoom Apps SDK (`@zoom/appssdk`) as a string. The strings for those cases are `'inMeeting'`, `'inMainClient'`, `'inWebinar'` and `'inImmersive'`, among other possible values. An app obtains the current one from the `context` field of the object returned by `getRunningContext()`.

```javascript
const { context } = await zoomSdk.getRunningContext();
```